HIPAA compliance on Amazon Bedrock or Google Cloud's Agent Platform involves the parties that receive user data, prompts, and completions: the cloud service provider and any remote MCP servers that are configured. The provider relationship needs a business associate agreement (BAA), and each MCP server should be checked for HIPAA compliance ahead of being connected. Enabling data sharing for a Claude model on the Google platform additionally lets Anthropic access prompts to that model and its responses. These requirements apply to Claude Desktop on third-party (3P), the mode that uses an organization's chosen inference provider.